**I heard `budget_tokens` is going away everywhere, so I'm stripping it from all our services, including the Claude Haiku 4.5 one. Good plan?**

Leave the Haiku service as it is. Claude Haiku 4.5 and Claude Opus 4.5 offer only extended thinking, the mode with `thinking.type` set to `"enabled"` and depth fixed by `budget_tokens`. Neither model has adaptive thinking, so there is nothing on them to convert to.

Thinking requests to these two models should hold on to `budget_tokens` until you move them to a model that has adaptive thinking. That move is more pressing for Claude Opus 4.5, because the model itself is deprecated. Your cleanup does apply to services on Claude Opus 4.6 and Claude Sonnet 4.6, where extended thinking is deprecated and adaptive thinking is the replacement.